**`thinking.type` by Claude model generation**

`thinking.type` selects the thinking mode in a Claude API request, and the valid value depends on the model's generation:

| Models | Setting |
|---|---|
| Claude 4.5 and earlier that support only extended thinking | `{"type": "enabled", "budget_tokens": N}` |
| Claude 4.7 and later | `{"type": "adaptive"}` |

Mismatches fail both ways with a 400 `invalid_request_error`. Claude 4.7 and later don't support extended thinking and refuse `enabled`, while the extended-thinking-only models refuse `adaptive`.